To alert on problems in a Claude Managed Agents session, a developer watches the event stream that the session produces. The four statuses (`rescheduling`, `running`, `idle` and `terminated`) describe where the session is in its lifecycle, and none of them is a dedicated error status. When something goes wrong, the error surfaces in the stream as an event whose type is `session.error`.